**How a hook learns its session, directory and event**

A Claude Code hook that needs to know which session it belongs to, where the transcript is, which directory is current, which permission mode applies, or which event triggered it finds all of that on stdin as JSON. The matching keys are `session_id`, `transcript_path`, `cwd`, `permission_mode` ("ask" or "allow") and `hook_event_name`, for instance `"hook_event_name": "PreToolUse"`. Anthropic's hook-development skill calls these the common fields of the hook input, sent to all hooks regardless of event.